**Q: In the Claude Code VS Code extension, don't I always have to type `@browser` before Claude can touch Chrome?**

Not if the Chrome integration's **Enabled by default** setting is on. With that setting on, every VS Code session connects to your browser as the session starts, so Claude can use the browser before you've typed `@browser` at all.

Connecting at start requires Claude Code v2.1.287 or later, and `claude --version` tells you which version you have. To turn the setting on from VS Code, type `/chrome` in the prompt box and flip the **Enabled by default** switch. The CLI shares the same setting. It does raise context usage, since the browser tools and their instructions remain loaded.